**What client ID goes in `bootstrapOidc`?**

*Setting up bootstrap sign-in for Claude Desktop. What kind of app registration does the identity provider need?*

`clientId` is a required string inside the `bootstrapOidc` object, the key that describes your OpenID Connect identity provider for signing in to the bootstrap server. Its value is the OAuth client ID of the desktop app registration at that provider. Register the app as a public client that uses PKCE, then copy its client ID:

```json
{"clientId":"YOUR_CLIENT_ID","issuer":"https://idp.example.com","scopes":"YOUR_SCOPES"}
```

`bootstrapOidc` has been available since Claude Desktop 1.10628.0 and can be set only in an MDM profile or the local configuration file. In an MDM profile, the whole object goes in as one JSON string.